**Reading a custom explanation for a refused model switch in Claude Code**

Suppose you try to change models in Claude Code and get this:

```text
Model switch to Opus 4.6 was blocked by a PreModelSwitch hook: Opus 4.6 is retired for this project. Use a newer model.
```

The explanation about Opus 4.6 being retired came from the hook, which attached it while denying the change or requesting confirmation. Your session hasn't changed models. To proceed, do what the explanation requests or choose another model that your hooks permit. The hook type that decides on model switches and supplies these reasons is PreModelSwitch.